Lena's Model Context Protocol (MCP) shipping tool takes a nested `destination` object and an array of parcels. She wants both the destination country and each parcel's carrier copied into HTTP headers.

Only the country qualifies. In MCP revision 2026-07-28, the `x-mcp-header` annotation, which Streamable HTTP clients mirror into an `Mcp-Param-{name}` header, MUST only be applied to statically reachable properties: those reached from the schema root through a chain made solely of `properties` keys. Nested objects are allowed:

```json
"properties": {
  "destination": {
    "type": "object",
    "properties": {
      "country": {"type": "string", "x-mcp-header": "Country"}
    }
  }
}
```

The chain MUST NOT pass through `items` or other array keywords, `oneOf`, `anyOf`, `allOf`, `not`, `if`/`then`/`else`, or `$ref`. The carrier sits under `items`, so annotating it would make the annotation, and thus the whole tool definition, invalid.